### The `type` key and related fields in `Write` output (Python Agent SDK)

In the Python Agent SDK, the output of the `Write` tool, which writes content to a file, has a `type` key with two possible values. `"create"` means that the write produced a new file, and `"update"` means that it overwrote an existing one. The output also has `filePath`, the file that was written, and `content`, the text that was written. An optional bool, `userModified`, says whether the user edited the proposed content before accepting it.

```python
# Excerpt of the Write output
{
    "type": "create" | "update",
    "filePath": str,
    "content": str,
    "userModified": bool | None,
}
```